**The hill-climb report happily accepted `id` instead of `prompt_id`, so I figured it would also take `latency` and `num_tool_calls`. Will it?**

No, that leniency is narrow. The report adapter for `/claude-api hillclimb` treats `id` and `case_id` as alternative spellings of `prompt_id` in `results.jsonl`. Performance keys get no such treatment: they are read by exact name. Write `latency_s`, `tool_calls`, `web_searches` and `usage`, with `input_tokens` and `output_tokens` inside `usage`.

A row that keeps your `id` spelling and uses the correct perf names looks like this:

```json
{ "id": "case_17", "rep": 0,
  "latency_s": 12.4,
  "tool_calls": 2, "web_searches": 1,
  "usage": {"input_tokens": 1200, "output_tokens": 480} }
```